Twelve skills, each described as independent, make up one Claude marketplace plugin for connecting to APIs. By the listing's account, their coverage runs from secure authentication and validation through field discovery, read-only queries, pagination and sync, and on to caching, quotas, normalization, permissions and credential lifecycle. The plugin that bundles them is API Connections - Automations.app, and its developer is Automations.app.